**Troubleshooting: 400 error when creating a Managed Agents session with web tool allowlists**

*Symptom.* In Claude Managed Agents (beta header `managed-agents-2026-04-01`), creating a session returns a 400 error. The agent has an enabled `web_search` or `web_fetch` tool with `allowed_domains`, the list of the only hosts that tool may reach. The session uses a cloud environment with `limited` networking.

*Cause.* Although both web tools execute on Anthropic's servers rather than in the sandbox, a cloud environment with `limited` networking applies its own host list, `allowed_hosts`, to them. Every `allowed_domains` entry on an enabled web tool has to fall within `allowed_hosts`. When one does not, session creation fails, and a session update that introduces such an entry fails with the same 400.

*What to check.* The two lists use different matching. A tool's entry includes its subdomains. An `allowed_hosts` entry matches a single exact host unless it begins with `*.`. For the tool entry `docs.example.com`:

| `allowed_hosts` | Is the entry within it? |
| --- | --- |
| `["example.com"]` | No |
| `["docs.example.com"]` | Yes |
| `["*.example.com"]` | Yes |

*Fix.* Either put the missing host into `allowed_hosts` or drop the entry from `allowed_domains`.

*Related runtime behavior.* Once a session is running in such an environment, `allowed_hosts` still applies. Fetching a URL on an unmatched host yields a `url_not_allowed` error result, and search leaves results from unmatched hosts out.